Before a target company can be valued against its peers, the peers have to be chosen, and the first test is whether a candidate operates in the same industry or sector. Four further tests follow: does it run a similar business model, is it of comparable size in market cap and revenue, does it have a similar growth profile, and does it cover similar geographies. These selection criteria, with industry or sector named as the primary requirement, open the comparable companies step of Task 3 (Valuation Analysis) in the initiating-coverage skill of Anthropic's financial-services GitHub repository.